**`poller`, `stats` and `stop` under environment work**

`poller`, `stats` and `stop` are client methods for environment work in Claude Managed Agents (beta). They apply to self-hosted environments, and they are nested under `work` on the environments resource. The Python and TypeScript SDKs use the same names for them:

```
client.beta.environments.work.poller
client.beta.environments.work.stats
client.beta.environments.work.stop
```